Dolly, a platform for UK teachers that uses Claude in Amazon Bedrock, changed both quiz marking and report writing, according to Anthropic's Dolly case study. Marking quizzes for a class of 30 students used to take a teacher 1.5 to 2 hours. With Dolly it became instant, and each student received detailed feedback. AI-generated narrative summaries also cut report writing time by 50%.